An amateur-astronomy club keeps twenty years of observation logs as compressed archives, each holding text notes and a small database file. The member building a question-answering bot assumes that everything must be unpacked and indexed before Claude can touch it.

The code execution tool's container offers more than Python libraries. It also includes command-line tools such as unzip, unrar and 7zip for archives, rg (ripgrep) for searching text, fd for finding files, sqlite for databases and bc for arithmetic. Claude runs them through `bash_code_execution`, the shell sub-tool it gains automatically once the request's tools include this definition:

```json
{
  "type": "code_execution_20250825",
  "name": "code_execution"
}
```

Claude can therefore extract an archive, search the notes for a comet's name and query the database in one place. Extracted data must fit the 5 GiB of workspace storage, and the container has no internet access for fetching other utilities.